**Q: Anthropic Java SDK, default blocking client. What does `createStreaming` return, and how do I read it?**

On a synchronous client you get a `StreamResponse`, from the package `com.anthropic.core.http`, parameterized with the event type `RawMessageStreamEvent`. Open it in a try-with-resources block, call `stream()`, and process the chunks of Claude's response one at a time:

```java
import com.anthropic.core.http.StreamResponse;
import com.anthropic.models.messages.RawMessageStreamEvent;

try (StreamResponse<RawMessageStreamEvent> streamResponse = client.messages().createStreaming(params)) {
    streamResponse.stream().forEach(chunk -> IO.println(chunk));
    IO.println("No more chunks!");
}
```

Here `client` is an `AnthropicClient`, for example from `AnthropicOkHttpClient.fromEnv()`, and `params` is your `MessageCreateParams`. The last print statement runs after every chunk has been handled. Before JDK 25, substitute `System.out.println` for `IO.println`.